Rosalind owns the Claude account for a publishing house whose editors work on their own mix of laptops. The company never bought software for managing devices centrally, so she assumes she has no say over how the Claude desktop app behaves on those machines.

Because the company is on the Enterprise plan and she is an owner, she does have a say. Organization settings give owners desktop controls that work without a device management (MDM) tool. From there she can control auto-updates, workspace folders, local MCP servers, and desktop extensions, and she can block other accounts.

These controls matter for the new unified Claude experience (Chat and Cowork unified), in which members can link a computer through the desktop app so Claude can reach local folders, local MCP servers, and applications. The Help Center article Enterprise configuration for Claude Desktop has the details.